**Recognizing a deployment run in JSON**

A Claude API JSON body whose top-level `type` is `"deployment_run"` describes one Managed Agents deployment execution. In the example, seven more fields sit beside `type`. The excerpt below omits the three object-valued fields, which are `agent`, `error` and `trigger_context`:

```json
{
  "id": "id",
  "created_at": "2019-12-27T18:11:19.117Z",
  "deployment_id": "deployment_id",
  "session_id": "session_id",
  "type": "deployment_run"
}
```

This shape comes from the example 200 response of the beta endpoint Get Deployment Run.